Carlos is an Owner of his company's Claude Enterprise organization, and every request to change the pull request agents lands on him. He would like the developer-productivity lead, Mei, to handle them, without handing her control of the company's spending.

On the Enterprise plan, an Owner can delegate Claude Ship, the set of agents for GitHub pull requests, by giving a member the **Claude Ship Admin** permission. With it, Mei can set up and manage Code Review, PR Steward, and Claude Approvals (the last two are in public beta) for all repositories, and she can view their analytics.

The permission doesn't let her add usage credits, through which the agents are billed, or change organization spend limits. Carlos grants it through a role created in **Organization settings > Roles** with **Claude Ship Admin** set to **Can manage**.